Recognizing which serial port belongs to an M5Stack board depends on the operating system and on how the board connects. A native-USB board shows up as `/dev/ttyACM0` on Linux and `/dev/cu.usbmodem1101` on macOS. A board behind a UART bridge shows up as `/dev/ttyUSB0` on Linux, and one with a CH9102 bridge as `/dev/cu.usbserial-XXXX` on macOS. Windows uses names such as `COM3` or `COM4`, which can be looked up under Device Manager → Ports. These naming patterns come from the m5-onboard skill of the cwc-makers plugin.